Before deciding whether to touch a household's accounts at all, an advisor wants to see how far the holdings have moved from their targets. He has no use yet for changes to consider or a memo. The portfolio-rebalance-review skill in the Claude for Financial Advisors plugin accepts this as an optional input: the advisor can ask for analysis only rather than a full rebalance prep. A full review runs through performance, drift, analytics, model mapping, rebalance prep and a rebalance rationale memo. On the analysis-only path, the skill tells Claude to skip Steps 3–5 and go from Step 2b (Portfolio Analytics) straight to Step 6, which writes the drift analysis on its own. Drift here means the comparison of the current allocation with the targets in the investment policy statement or the assigned model.